Budgeting for a bot that fixes failing builds at a logistics company, a developer multiplied every prompt token by the full input price and got a total she could not reconcile with Anthropic's published per-attempt costs. One thing to check is how Anthropic's internal agentic-coding benchmark prices a run.

Costs there are stated per attempt, at list prices, and follow the way a customer's organization is metered. For every request in the agent loop, the prompt that came before is counted as a prompt cache read, and the tokens added by that request are counted as a 5-minute cache write. Calls to an advisor, a second model that the working model consults, use no cache and are priced from their recorded tokens. To make her estimate comparable, she should split each request the same way; the cache-read price depends on the model.